The `/customer-research` skill in Anthropic's customer-support plugin ranks research sources in five tiers and attaches a confidence rating to each. Tier 1 covers official internal docs, the knowledge base and policies. It is rated High and is to be trusted unless clearly outdated, so the skill says to check dates. Tier 2 covers the CRM, support tickets and meeting notes. Its rating is Medium-High, because such records may be subjective or incomplete.